**Triage order in debug-zoom-integration**

The debug-zoom-integration skill, in the partner-built Zoom plugin for Claude (anthropics/knowledge-work-plugins), gives Claude a five-step order for triaging a failing Zoom integration:

1. Auth and app configuration
2. Request construction or event verification
3. SDK initialization or platform mismatch
4. Media/session behavior
5. MCP transport and capability assumptions

Auth and app configuration therefore come first, and MCP transport and capability assumptions are examined last.